**Decision guide: choosing a command in RPG Maker Helper by oasis-b**

RPG Maker Helper by oasis-b is a Claude plugin for RPG Maker MV and MZ projects. Besides its single skill, rpg-maker-helper, it offers five commands, and each answers a different kind of question.

| What you want | Command | What the command does |
|---|---|---|
| Bugs located, with fixes explained | `/bug-hunt` | Finds bugs in the project and explains how to fix each one in the editor |
| An understanding of a single map | `/explain-map` | Walks through one map, its exits, its events and what happens where |
| A check on the game's plugins | `/plugin-audit` | Checks RPG Maker plugin order and conflicts, and sums up what each plugin does |
| The reason something fails to happen | `/trace` | Traces a switch, variable, item or quest through the whole game and finds why something does not happen |

The fifth command is `/world-map`, which suits a question about all the maps together.

Two of the choices sit close to each other. Pick `/trace` when you can already name the switch, variable, item or quest involved and want it followed across the entire game. Choose `/bug-hunt` when the aim is to have the project searched for bugs, with an editor fix described for every bug found.

The word "plugin" has two meanings here. RPG Maker Helper is itself a plugin for Claude, while the plugins that `/plugin-audit` examines are the RPG Maker plugins whose order and conflicts it checks.